Versioning in the Claude Enterprise Analytics API works through a request header named `anthropic-version`. A client sends it on every request, whether the call is for engagement and adoption data (user activity, summaries, projects, skills, connectors) or for cost and usage reports. The header's value is one of the available API versions, shown here as a placeholder:

```
anthropic-version: <API version>
```